**Q: Which model IDs work with the code execution tool on the Claude API?**

The code execution tool (Claude's sandbox for Bash commands and file operations) supports these models, grouped by family:

- Fable: `claude-fable-5-2`, `claude-fable-5-1`, `claude-fable-5`
- Mythos: `claude-mythos-5-2`, `claude-mythos-5-1`, `claude-mythos-5`, `claude-mythos-preview`
- Opus: `claude-opus-5-6`, `claude-opus-5-5`, `claude-opus-5`, `claude-opus-4-8`, `claude-opus-4-7`, `claude-opus-4-6`, `claude-opus-4-5-20251101`
- Sonnet: `claude-sonnet-5-6`, `claude-sonnet-5-5`, `claude-sonnet-5`, `claude-sonnet-4-6`
- Haiku: `claude-haiku-5-5`, `claude-haiku-4-5-20251001`

Two of those IDs carry a date suffix, `claude-opus-4-5-20251101` and `claude-haiku-4-5-20251001`. All twenty models accept each of the three current tool versions: `code_execution_20250825`, `code_execution_20260120` and `code_execution_20260521`.